Deepa manages rental homes for a small agency, and the records for her portfolio sit in PropertyMe. The agency's owner has asked her to understand the portfolio more deeply before their next planning meeting, and she wonders whether Claude could be linked to those records.

The Claude marketplace lists a plugin named PropertyMe for this purpose. A plugin here is an add-on listed in the marketplace, and this one carries the label "Anthropic verified". Its listing describes what it does in one line: "Connect PropertyMe to Claude to access deeper insights and get more from your portfolios." That promise of deeper insight is the listing's own claim. It matches Deepa's goal because her question concerns a portfolio held in PropertyMe, which is the system the plugin connects to Claude. She can find the listing at https://claude.com/marketplace/plugins/propertyme.